**Thinking, tool choice and effort on Claude Opus 5.6**

Three request controls shape how a Claude model approaches a Messages API call: whether it thinks, whether it must call a tool, and how much effort it applies. Claude Opus 5.6 narrows the first two and sets its own default for the third.

Thinking has no off switch on Claude Opus 5.6. A request may omit `thinking` or give it the type `"adaptive"`, and adaptive thinking runs in either case. Code written for Claude Opus 5, 4.8, 4.7, 4.6, 4.5 or 4.1, or for Claude Sonnet 5, meets this as a change.

Tool choice, set through `tool_choice`, accepts the types `auto` (the default) and `none` on Claude Opus 5.6. Forcing a call isn't possible, so applications coming from Claude Opus 5, 4.8 or 4.7, or from Claude Sonnet 5, ask for the tool call in the prompt instead.

Effort is the control that remains for reducing thinking: a lower level means less of it. Claude Opus 5.6 starts at `medium`. Claude Sonnet 5.6 has the same default, while Claude Opus 5, 4.8 and 4.7 and Claude Sonnet 5 and 5.5 default to something higher.

From Claude Opus 5.5 and from Claude Sonnet 5.6, existing thinking and tool choice settings carry over. Both moves still call for a look at the data retention requirement. Coming from Claude Opus 5.5, check whether the code edits earlier turns of a conversation. Coming from Claude Sonnet 5.6, replace any Sonnet model named as an advisor or a fallback.